**Fields returned by the `desktop_config` endpoint**

The Admin API's `desktop_config` endpoint, read with a GET to `https://api.anthropic.com/v1/organizations/desktop_config`, returns a Claude Desktop deployment's configuration with six fields:

- `config`: the organization-wide configuration in the nested v2 bootstrap format, with header values replaced by a placeholder.
- `status`: `active` or `disabled`.
- `group_settings`: the per-group permission policies.
- `version`: an integer that goes up with every change.
- `checksum`: a digest of `config` and `group_settings` as returned.
- `updated_at`: the time of the last change.